**Q: We use Claude through a cloud provider. Do async tools work everywhere, including with Managed Agents?**

It depends on the platform. Async tools let Claude keep working while a tool call runs. As of Anthropic's launch on December 9, 2026, three platforms supported them in both the Messages API and Claude Managed Agents: the Claude Platform, Claude Platform on AWS, and Claude Models on Google Cloud (Anthropic managed). On three others, async tools were available only in the Messages API: Amazon Bedrock, Claude Models on Google Cloud (Google managed), and Microsoft Foundry. Google Cloud appears in both groups, so check whether your offering is Anthropic managed or Google managed. Claude Platform on AWS and Amazon Bedrock also fall into different groups.